**What `on_hold=True` on a stored token record means**

`on_hold=True` on a `ConnectionTokens` record says that the customer's refresh token might have been used. Anthropic's Python refresh sample for Linked billing (Claude Platform OAuth, beta) stores that flag, with `hold_reason="lost"`, before the token leaves the process. Should the process crash partway through, the flag survives, and each later call for the connection raises `RefreshOnHoldError` and sends nothing.

```python
if tokens.on_hold:
    raise hold_error(connection_id, f"Reason: {tokens.hold_reason}.")
...
held = replace(tokens, on_hold=True, hold_reason="lost")
save_tokens(connection_id, held)
```